**Comparison: Zoom Group scopes and Zoom Team Chat Group scopes**

Zoom's classic OAuth scopes use the word "group" for more than one kind of object. The classic scopes reference in the Zoom plugin for Claude (anthropics/knowledge-work-plugins) places account groups under its Group category and places Zoom Team Chat Groups, which the APIs call IM directory groups, under IM Group. Both sets follow a three-scope pattern of read, write and master.

| Role | Group | Team Chat Groups |
|---|---|---|
| Read | `group:read:admin` ("View groups"), 8 APIs | `imgroup:read:admin`, 3 APIs |
| Write | `group:write:admin` ("View and manage groups"), 21 APIs | `imgroup:write:admin`, 8 APIs |
| Sub accounts | `group:master` ("View and manage sub account's groups"), 21 APIs | `imgroup:master`, 8 APIs |

The Group set is the larger one. `group:read:admin` lists groups, gets a group, lists group members, group admins and group channels, and gets a group's settings, its locked settings and its webinar registration settings. `group:write:admin` carries those eight and thirteen more: creating, updating and deleting groups; adding, updating and deleting members; adding and deleting group admins; updating group settings, locked settings and webinar registration settings; and uploading and deleting Virtual Background files. `group:master` has an identical list of 21 and is the scope for sub accounts' groups.

On the Team Chat side, `imgroup:read:admin` lists IM directory groups, retrieves one, and lists its members. `imgroup:write:admin` keeps those three and adds creating, updating and deleting a group along with adding and deleting members. `imgroup:master` applies the same eight APIs to a sub account's groups.